**Q: I used the Claude Science desktop app for a while and now I can't get anywhere with it. Is it gone? What happens to my work?**

The standalone Claude Science desktop app has closed, but Claude Science itself continues inside Claude. It is now a set of plugins and interactive viewers that you turn on in Claude. With them you analyze data, search the literature, and explore your results in a chat. Because you used the old app, you can bring your work over: go to claude.ai/move-claude-science to add it to Claude. There is also a migration FAQ for former app users who have questions about the move.